**Request templates to send an Owner during a beta MCP tunnel replacement**

Several steps in replacing a Claude Enterprise MCP tunnel marked "This is a beta tunnel" need an Owner, meaning an Owner or Primary Owner. The messages below are in sending order.

**Before starting, if the tunnel was installed with a Tunnels API key**

> Please revoke the Tunnels API key we installed with. Go to **Organization settings > Tunnels** and click **Manage keys** under **Tunnels API**. Helm recorded the key in its release history Secrets, and it stays recoverable from our cluster until you revoke it.

Send this again after each later use of such a key.

**After the new tunnel passes its test tool call**

> The replacement tunnel has a new domain, so every connector has a new URL. Please add the connectors we didn't add during setup. Leave the old ones in place, because members haven't moved yet.

At this point, ask members to connect again, and wait until they do.

**Once members have connected**

> Please open **Organization settings > Connectors** and remove each custom connector that points at the old domain.

**After every install of the old tunnel is stopped**

> Please archive the old tunnel. Open the tunnel with the *old* domain and select **Archive** in its three-dot menu. Check the domain first, since archiving is permanent. There are no connect or setup tokens to revoke beforehand, because this tunnel has none.